**The prefix guarantee for `event_delta` previews**

In Claude Managed Agents streaming (beta), `event_delta` events carry pieces of a message preview, and the buffered `agent.message` event that follows carries the complete content. Joining a preview's deltas yields a prefix of the buffered text. It is not necessarily the whole text, because deltas may be shed under load. The guarantee reduces reconciliation to one replace: discard the preview and keep the buffered event. With `preview` as the joined delta text and `final` as the buffered text, this Python check holds:

```python
final.startswith(preview)
```